Having inherited a collection of Plugins from a colleague who left, a game studio's tools programmer cannot tell whether he should upload new ones or change a connected Git repository. The read-only `source` attribute of the `anthropic_beta_plugin_marketplace` data source, in the Anthropic Terraform provider (public beta), tells him where a plugin marketplace's Plugins come from.

A value of `manual` means that the Plugins are uploaded. The values `github`, `gitlab` and `public_git` mean that they are synchronized from the Git repository the owner connected, and nothing can be uploaded into such a marketplace. A fifth value, `directory`, stands for Anthropic's own catalog, which this API does not list.

```hcl
data "anthropic_beta_plugin_marketplace" "tools" {
  marketplace_id = var.marketplace_id
}

output "plugin_source" {
  value = data.anthropic_beta_plugin_marketplace.tools.source
}
```